`CLAUDE_CODE_DISABLE_NONESSENTIAL_TRAFFIC`, `CLAUDE_CODE_DISABLE_FEATURE_FLAGS` and `DISABLE_GROWTHBOOK` are environment variables that turn off feature-flag evaluation in Claude Code. Any of them can be named in the error "Remote Control requires feature-flag evaluation", which blocks Remote Control, the feature for reaching a local session from claude.ai/code or the Claude mobile app. The fix is to unset the named variable wherever it is defined. That can be your shell environment or the `env` block of a `settings.json` file.